A developer at a logistics company runs a security server that screens what dispatchers send to Claude. It usually answers in under a second, and she wants to limit how long anyone waits when it stalls.

Inference hooks, available only to Claude Enterprise organizations, hold each prompt until the organization's AI security server returns an allow or deny verdict. The wait is capped by **Prompt verdict timeout (ms)**, which accepts 1 to 10,000ms and defaults to 5,000ms. On the Inference hooks settings page in claude.ai, it sits under the **Check prompts and tool calls** switch. If the page doesn't show that switch, the field is under **Failure handling**.

The budget covers the entire exchange, and a slower verdict counts as an unreachable server. She should therefore enter the lowest value that her server can reliably meet and click **Save changes**.